**Shipping default configuration with a Claude Code plugin**

Plugin authors who wanted to deliver default configuration together with a Claude Code plugin gained that ability on February 19, 2026. The change was part of Claude Code 2.1.49. Under it, the defaults travel in a file that the plugin itself ships, and the name of that file is `settings.json`.